Claude Fable 5.1, in its released version, scored 85.7% on Anthropic's internal agentic-coding benchmark when it worked alone. It ran at `high`, its default effort, and had one attempt per task on October 7, 2026. The score corresponds to 317 of the 370 repository tasks, each graded by the repository's own tests.